**Q: Binder-gauntlet controls passed. So my designs bind?**

No. In Anthropic's binder-gauntlet skill for designing and checking de novo miniprotein binders, the controls say something about the pipeline and leave the designs' binding unproven. The skill's caveat file, `references/honest-limits.md`, puts it this way: "The controls show the pipeline is not trivially fooled — it separates a known binder from scrambled and decoy sequences — not that these designs bind." A good control result therefore tells you that the pipeline can distinguish a sequence already known to bind from scrambled and decoy sequences. Whether your own designs bind the target is a separate question that the controls do not answer.